**Which part of an MCP proposal holds which content**

Objections that people raised, alternative designs that were weighed and evidence that consensus exists all belong in the Rationale section of a Model Context Protocol (MCP) Specification Enhancement Proposal (SEP). Detail sufficient for implementations that are built independently and still interoperate is the requirement on the Specification section. One section can sink a SEP with no other fault present: the proposal can be rejected solely because its Motivation is insufficient.